Six quiet weeks after launch, the listener that a property-management platform deployed for Anthropic's flagged-message reports has logged zero incoming calls. The developer can't tell whether nothing was flagged or the listener is broken.

The silence proves nothing, because nothing will ever call that listener. Enterprise Frontier Safeguards (beta) delivers these reports as Safety Cases, and Anthropic sends no webhooks for them. Anthropic expects Safety Cases to be rare, so a long quiet stretch is plausible, but it has to be confirmed by looking.

There are two ways to look. Monitor the Case bucket, the storage in your own cloud account where Anthropic writes Safety Case files, and raise an alert when a new file appears. Or poll the Safety Cases API, which is in beta and available on select platforms. Replacing the listener with either one lets the team respond quickly.